**`--agent` and agent frontmatter in Claude Code**

The `--agent` flag runs an agent as the main-thread agent of a Claude Code session:

```
claude --agent <name>
```

Two April 2026 releases widened which fields of the agent's frontmatter, the settings block in its definition, took effect in that mode. Claude Code 2.1.116 (April 20, 2026) made the frontmatter `hooks:` fire. Claude Code 2.1.117 (April 22, 2026) began loading the frontmatter `mcpServers` for those sessions.